Testers of an apartment maintenance request portal report two oddities in its Claude connector: a connection started in one tab finishes with another tab's details, and the pending connection vanishes right after login.

Both trace back to the first step of handling Claude's request, the authorization request that Claude sends to the portal's server during signing in with Claude (a beta service). The server validates it like any other authorization request. It then saves the request and the current time in the browser session under a new random value, and carries that value in its pages so that two open tabs don't mix. That addresses the first report. For the second, a server that resets the session at login has to carry Claude's saved request over to the new session.